Forecasting next month's spend on Claude in Microsoft Foundry is a job for Azure's Cost Management, which also monitors current costs. Digging into individual requests and responses calls for querying the logs, which Azure Log Analytics handles. Watching whether latency or error rates are rising, or how much API traffic is flowing, belongs to Azure Monitor. Claude usage on Foundry is observed with these standard Azure tools.